**Why a Claude Desktop server can appear under two labels**

A server that Claude Desktop provides in-process doesn't always get the same `tool_source` in Claude Code's `claude_code.tool_decision` telemetry event. Inside a nested session, such as one spawned by Claude Code, it shows up as plain `"mcp"`. The result differs when Claude Desktop launched the session through its `claude-desktop`, `claude-desktop-3p` or `local-agent` entrypoint and that session is not a nested child. Claude Desktop then owns the session, and the server is labeled `"sdk_host_builtin_mcp"`.